Rafael builds audio effects in C++ on a Windows desktop. He would like Claude Code to have code intelligence and formatting for his project, but every install instruction he has seen so far was a Mac or Linux command.

Windows is covered in the README of clangd-lsp, the plugin in Anthropic's `anthropics/claude-plugins-official` repository that provides the clangd C/C++ language server for Claude Code. It offers two routes. One is to download from the LLVM releases page at github.com/llvm/llvm-project/releases. The other is a single `winget` command:

```bash
winget install LLVM.LLVM
```

Rafael prefers the terminal, so he uses `winget` with the identifier `LLVM.LLVM`. A colleague who would rather fetch the download by hand can take it from the releases page instead. The README also links a Getting Started Guide at clangd.llvm.org/installation.